**Q: I've read plenty of state privacy laws and they overlap a lot. Am I right that the privacy-legal reg-gap-analysis skill goes after the differences instead of starting from zero each time?**

You are right. The reg-gap-analysis skill, part of the privacy-legal plugin in Anthropic's claude-for-legal repository, includes the question "What's actually new?" in its scoping step. The skill's own claim is that many "new" state privacy laws are 90% CCPA (California Consumer Privacy Act) with tweaks.

On that basis, it tells Claude to identify the delta, meaning the difference between the new law and what the company already complies with, rather than analyze the full text. The skill says this of many state laws, not all of them.